**Local Claude Code session versus local with Remote Control: where do I start each, and where do I type?**

A plain local session begins in your terminal, in your IDE, or in the Desktop app with **Local** selected, and you chat in the same place you launched it. Remote Control is still a local session, with code running on your machine, but it widens both lists. You can start it from the terminal, the VS Code extension, the Desktop app, or your phone or browser. For chatting, claude.ai and the mobile app are available in addition to wherever you started. A Remote Control session keeps running only while it stays open on your machine.